**When a sandboxed command can't change hooks or skills in an added directory**

Settings, skills, agents, commands and hooks under `.claude` became off limits to sandboxed writes in added directories on November 13, 2026, matching the protection the launch folder already had. Git operations can run into protected files too: when an autostash pull, `git stash` or `git checkout` in the sandbox fails to update them, Claude receives a note about it. Both changes shipped in Claude Code 2.1.325.